A clinic scheduler learns that a participant took her last dose of study drug yesterday because of side effects, and wonders whether to cancel the remaining appointments. Under the clinical-trial-protocol skill in Anthropic's anthropics/healthcare repository, the appointments stay, because protocol Section 7.1 keeps a participant in follow-up after the intervention is discontinued.

Adverse event monitoring continues for 30 days after the last dose, or longer for devices and long-acting agents. The participant continues scheduled visits per the Schedule of Activities, and primary and secondary endpoint assessments continue per protocol. If survival is an endpoint, survival status is still collected. An end-of-treatment visit is completed, with assessments per the Schedule of Activities, and the reason for stopping is clearly documented in the eCRF (electronic case report form). In a trial drafted this way, the scheduler keeps the visits and makes sure the end-of-treatment visit takes place.